Can Claude's reasoning be cached when nothing on the reasoning itself marks it for caching? On the Claude API it can. A breakpoint placed further along the conversation covers the content ahead of it, and any thinking blocks in that stretch are cached with it. A developer doesn't see those blocks again, yet every cache read of them is counted as input tokens. The marker has to go on some other content, because thinking blocks can't have `cache_control`.